A code review bot at a small software consultancy comments on pull requests using an older Claude model, and the team lead has approved a move to Claude Opus 5.6. The developer assigned to it plans to borrow a colleague's notes from a different project, which upgraded to Claude Sonnet 5.6 last month.

Those notes concern another model. The Claude Platform documentation includes the Claude Opus 5.6 migration guide, a document dedicated to this model and written for developers arriving from previous Claude versions. Since Claude Opus 5.6 is the destination, that guide is the one to read before changing the bot. Claude Sonnet 5.6 is handled in a separate guide.

Two other references help alongside it: the API overview gives detailed specifications, and the Claude Platform release notes cover API updates. Should problems appear during the migration, the developer can contact support.